"Can we treat this plugin as stable?" asks the operations lead at a bike-sharing company. The company's Terraform pipeline is about to start managing the Claude agent that triages repair reports, and the lead is deciding how much review time upgrades deserve.

The answer is no. The Anthropic Terraform provider, `anthropics/anthropic`, is in beta, and breaking changes are to be expected, so a newer release may require edits to a configuration that works today. The basic setup constrains the version in the root module, and `.terraform.lock.hcl` gets committed:

```hcl
terraform {
  required_providers {
    anthropic = {
      source  = "anthropics/anthropic"
      version = "~> 0.3.0" # replace with the newest minor version on the Registry
    }
  }
}
```

The lead should schedule review time for each provider upgrade on that basis.